Did Claude finish its turn, or is it asking for a tool? A client reading a Messages API stream cannot tell from the first event, where the relevant field is still `null`. The answer arrives just ahead of `message_stop`. A `claude-opus-5-6` reply that reasoned and then wrote text ended with `end_turn`; a `claude-opus-5` reply that called `get_weather` ended this way:

```sse
event: message_delta
data: {"type":"message_delta","delta":{"stop_reason":"tool_use","stop_sequence":null},"usage":{"output_tokens":89}}
```

Only that second value is the signal to execute a tool call. The field to read is `stop_reason`, inside the `delta` of `message_delta`.